The resolution/cost confirmation in the QuickDesign skill (anthropics/claude-plugins-community) is asked when the brief did not specify resolution and the cost multiplier is at least 2x. Its question is "Render at which resolution?". The recommended answer is 1080p, standard for UGC (user-generated-content style) reels, at ~480 credits per 12s segment. 720p costs ~360 credits, with quality loss visible on large screens but fine for social-only use. Auto lets Seedance pick based on the reference image's aspect, usually 1080p.